For Friday's lab meeting, a neuroscience technician needs one figure that shows her newly mapped cells beside the atlas cells.

The joint visualization recipe in the scArches guide (scvi-tools skill, Anthropic's bio-research plugin) produces it. After scArches mapping, query cells are embedded in the same space as the reference, so both embeddings go under one key, `X_scVI`. Cells are tagged by origin, merged, and given a shared UMAP:

```python
adata_ref.obsm["X_scVI"] = reference_model.get_latent_representation()
adata_query.obsm["X_scVI"] = query_model.get_latent_representation()

adata_ref.obs["source"] = "reference"
adata_query.obs["source"] = "query"
adata_combined = sc.concat([adata_ref, adata_query])

sc.pp.neighbors(adata_combined, use_rep="X_scVI")
sc.tl.umap(adata_combined)

import matplotlib.pyplot as plt
fig, axes = plt.subplots(1, 3, figsize=(15, 4))

sc.pl.umap(adata_combined, color="source", ax=axes[0], show=False, title="Source")
sc.pl.umap(adata_combined, color="cell_type", ax=axes[1], show=False, title="Cell Type")
sc.pl.umap(adata_combined, color="batch", ax=axes[2], show=False, title="Batch")

plt.tight_layout()
```

The result is three panels side by side, colored by origin, cell type and batch.